Moving from a genetic finding to a candidate treatment involves choosing and informing experiments and then designing therapies for the targets that were discovered. A genomics team at Australia's Garvan Institute of Medical Research was using Claude to accelerate those steps, according to Professor Joseph Powell, whose team it is. In his words to Anthropic, "It's a dramatic speed-up in the time it takes to go from a genetic signal to a potential therapy."